The Claude Code extension for VS Code makes Claude's work reviewable in the editor itself. Two things can be reviewed there: Claude's plans and Claude's edits to your files. Because the extension's chat panel sits beside the files you are working on, the conversation and the review both take place inside VS Code.